Two developers at a museum ticketing company want Claude to call tools on their internal exhibits server. One runs the company's Kubernetes cluster. The other looks after a lone Linux machine at a satellite office and assumes she must build a cluster before she can try anything.

An MCP tunnel in Claude Enterprise has a deployment route for each of them. On Kubernetes, the tunnel is deployed with Helm; in release 3.0.0 the chart is `tunnel` at version `3.0.0`. On a Linux host, it is deployed with Docker Compose, and release 3.0.0 is the first published release of the reference Docker Compose file.

She can take the Docker Compose route on her machine while her colleague uses Helm. Both setup paths include testing a tool call, and both developers verify the release in the same way before deploying.